`event_delta.event_id`, `event_start.event.id` and the `id` of the buffered event always hold the same value in Claude Managed Agents live previews, the feature that streams assistant text during generation. That value identifies the event being previewed, such as an `agent.message`. It is also the sole identifier on the preview events, because neither `event_start` nor `event_delta` has an `id` or a `processed_at` field belonging to itself.